# Worked example: planning a shopping agent in Python

Priya, a Python developer, has been asked to build a shopping agent with the Claude Agent SDK, Anthropic's SDK for building agents. She has never used the SDK. This is how she maps her goal onto the available examples.

**Step one: get something running.** Priya opens the Agent SDK quickstart. It supports both TypeScript and Python, so she follows the Python path, and the setup steps are part of the guide. By the end she has a working agent that locates bugs in a sample file and repairs them. The agent has nothing to do with shopping, but it is her first working agent.

**Step two: learn the concepts.** She turns to the Agent SDK series in the Claude Cookbook, where each recipe is a Python notebook. A later notebook catches her eye, yet she begins with the one-liner research agent. Every notebook in the series builds on the one before it and adds new concepts and capabilities, so she works forward from the start.

**Step three: choose a base for the real project.** For a shopping agent written with the Python Agent SDK, the starting point is the Claude for commerce reference implementation. It is a complete project, so Priya forks it and adapts it to her needs.

A colleague on her team is assigned the seller's side, a merchant agent, also in Python. His base is the same, because the Claude for commerce reference implementation is the starting point for merchant agents as well as shopping agents built with the Python SDK.